**Q: Server-to-server token for the Zoom Mail REST API: it expires after an hour, yes? And what's the request?**

Yes, the Zoom Mail reference in the partner-built Zoom plugin for Claude says the returned `access_token` is valid for 1 hour. It shows Server-to-Server OAuth as a POST to `https://zoom.us/oauth/token`, with a Basic `Authorization` header containing the base64-encoded `clientId:clientSecret`, content type `application/x-www-form-urlencoded`, and the body `grant_type=client_credentials`:

```javascript
async function getAccessToken() {
  const response = await fetch('https://zoom.us/oauth/token', {
    method: 'POST',
    headers: {
      'Authorization': 'Basic ' + btoa(`${clientId}:${clientSecret}`),
      'Content-Type': 'application/x-www-form-urlencoded'
    },
    body: 'grant_type=client_credentials'
  });

  const data = await response.json();
  return data.access_token;  // Valid for 1 hour
}
```

The reference's REST examples then send the access token in an `Authorization: Bearer` header.